The "Agents and products" page of Claude Marketplace lists Claude-powered software from Anthropic's partners. Among the products shown there are Chainguard, Checkmarx, CrowdStrike Charlotte AI, Cyera, Doppel, Rubrik Code Guardian, Runlayer, Tanium Cloud, Tenable Hexa AI, and Tines 3B. Each of these ten entries carries a short listing that describes what the product does.